Dmitri buys lumber for a small cabinet shop and asks Claude about plywood price trends. He gets a general explanation with no links, and he wanted this month's picture. The fix is to state the request outright. In the Claude apps, web search is the feature that lets Claude consult the live internet, and a user who wants to ensure that Claude uses it can include "Search the web" or "Use web search" in the prompt. Using a supported model such as Opus 5.5, Dmitri checks that "Web search" is ticked under the "+" button, then writes: "Search the web for current plywood price trends." The new Claude experience has no such toggle. Team and Enterprise accounts need an Owner or Primary Owner to enable web search in Organization settings > Capabilities before members can switch it on.